An insurance company's engineer is building a lookup tool over several hundred policy documents. An adjuster types a question such as "Which policies address water damage from burst pipes?" and expects the best matching policies first. The engineer wants to know what Claude should be asked to do, and in which order.

Summary indexed documents, an advanced retrieval-augmented generation (RAG) approach, splits the job into two steps that both use Claude:

1. Summarize. Claude generates a concise summary for each document in the corpus, meaning the full set of policies.
2. Rank. Given the adjuster's query, Claude ranks the relevance of each summary to it.

What gets ranked is the summaries, and the approach uses less context than traditional RAG methods. A worked code example appears under summary indexed documents in the summarization recipe of the Claude Cookbook, at https://platform.claude.com/cookbook/capabilities-summarization-guide.